Monitoring that counts only 400 responses will overlook searches that break while running. If a search by the Claude API's tool search tool fails during execution, for example on a regex with an unclosed parenthesis, the call still comes back with HTTP 200. To catch it, inspect the `content` of each `tool_search_tool_result` block and read its `error_code` and `error_message` fields. A failed search is marked by the content type `tool_search_tool_result_error`.